**The Access from table's status line**

The **Access from** table on a Claude Tag connector's page, which opens after an admin clicks **Connect**, shows a line beneath each new credential's name. **On for all of Slack.** means the credential applies everywhere. **Not assigned yet. Choose where Claude can use it.** means it is waiting, and the admin still has to pick its workspaces or channels under **Assign access** before Claude uses it there.